Hannah administers a bare Linux server where a Claude Code runner starts as a service, with no container. Builds sometimes fail to start new threads, yet she never configured any cap and can't see where one comes from.

The cap comes from systemd. For a runner in a Claude Code self-hosted environment (public beta, Team and Enterprise plans), the cgroup limit file `pids.max` is controlled by `TasksMax` on the runner's unit. If that setting is absent, systemd falls back to `DefaultTasksMax`, whose default is 15% of whichever is lowest among `kernel.pid_max`, `kernel.threads-max`, and the root cgroup's `pids.max`.

Her fix is to set `TasksMax` on the runner's unit explicitly. The value applies to that one unit, and threads count toward it as well as processes, so she should size it from what her sessions actually need at their peak.